**Q: I'm estimating costs for a research bot on the Claude API. It searches the web, fetches pages, and runs code on what it finds. Which line item covers the code execution?**

For that pairing there is none. On February 17, 2026, code execution on the Claude API became free when used with web search or web fetch. The condition matters: code execution used standalone, without either web tool, has its own pricing, so budget for it separately if another part of your app runs code alone.

The same release may shrink your token estimate too. Web search and web fetch gained dynamic filtering, which uses code execution to filter results before they reach the context window, for better performance and reduced token cost.